**Got a 400 from the Claude API that begins with `messages.1.content.0` and mentions thinking blocks. What is it telling me?**

It says that a thinking block you sent back differs from the one the API originally returned. Such a mismatch can trigger a 400 `invalid_request_error`. The opening part, `messages.1.content.0` in your case, is the position of the offending block in your request, so start looking there. The message also contains this text:

```text
`thinking` or `redacted_thinking` blocks in the latest assistant message cannot be modified. These blocks must remain as they were in the original response.
```

Compare the block at that position with the original response. With tool use, every `thinking` and `redacted_thinking` block from the assistant turn has to go back exactly as you received it.